# Decision Guide: What to Do Next After Setting Up ai-governance-legal

This guide covers the ai-governance-legal plugin in the `anthropics/claude-for-legal` repository, after its cold-start-interview skill has written the team's practice profile, the configuration that the plugin's other skills read.

**Is there a register of the AI systems in use?** If not, start there. The skill calls a missing model inventory the first thing to fix, because lacking one rules out a systematic impact assessment review and a quick response to an incident. Claude is instructed to state such gaps without softening them.

**Do vendor agreements contain AI-specific provisions?** They may not, and the skill warns that vendors could then train on your data, switch models without notice and disclaim all liability for AI errors. It considers the next renewal worth reviewing.

**Has a new AI rule been issued?** Run `/ai-governance-legal:reg-gap-analysis`. It diffs the regulation against your posture and shows which gaps open and what remediation is forced.

**Does a skill's output feel wrong?** The usual cause is a position that needs tuning. Saying "update my playbook to prefer X" or "change my escalation threshold to Y" has the relevant skill write the change, and the profile improves as it is used.

**How much of the configuration must change?**

- For a small edit, open the plain text file `~/.claude/plugins/config/claude-for-legal/ai-governance-legal/CLAUDE.md`.
- For one part, run `/cold-start-interview --redo <section>`.
- For everything, run `/ai-governance-legal:cold-start-interview --redo`.
- To re-check connections only, run `/ai-governance-legal:cold-start-interview --check-integrations`.

**Unsure which section to revisit?** The ones most often adjusted after first setup are the regulatory regimes in scope, the vendor AI review red lines, and the use case registry with its red lines.